Setting the advisor tool's `model` to `claude-fable-5-2` upgrades the advisor alone. The advisor tool is in beta and pairs an executor model with an advisor that is at least as capable. Every executor model accepts Claude Fable 5.2 in the advisor role, so the current executor can stay as it is. One caution applies to code that reads the advice text: a Claude Fable 5.2 advisor returns its advice encrypted.